**I assumed external keys in the Claude API only work with AWS KMS, and our keys are in Azure. Are we out of luck? What does the request need?**

Azure is supported. The beta Create External Key endpoint (`POST /v1/organizations/external_keys`) takes a `provider_config` body parameter that holds the key management service (KMS) provider's identity and auth coordinates, and it comes in three forms:

- `BetaAWSExternalKeyConfig` for AWS
- `BetaGCPExternalKeyConfig` for Google Cloud
- `BetaAzureExternalKeyConfigParam` for Azure Key Vault

Send the one that matches your provider, which in your case is the Azure Key Vault form. The other three body parameters, `display_name`, `geo` and `user_profile_id`, are optional. Take care with `user_profile_id`, though: omit it only for your organization's own key, never for a customer's key.